**I believed system messages were exempt from summarization, like the system prompt. Aren't they kept as-is?**

Mid-conversation ones aren't. With on-demand compaction on the Claude Messages API (beta, header `compact-2026-09-04`), any `role: "system"` message inside the summarized range gets summarized along with everything else. Once the `compaction` block replaces it, its text instructions no longer apply.

A per-message effort level set by such a message is dropped as well. Until a later message sets a level again, turns use the request's top-level `output_config.effort`, and if you haven't set that, the model's default. To keep an instruction or effort level in force, send it again in a `role: "system"` message right after your next new `user` turn and leave it in the history.